**Are `created_by`, `principal` and `scope` plain strings in the Claude API's revoke response?**

I typed all three as ID strings in my model class for the key revocation response, then a colleague said that looked wrong. What shape do they have?

**Answer:** Your colleague is right. In the sample `APIKey` object returned by the Claude API's Revoke API Key endpoint (`POST /v1/organizations/api_keys/{api_key_id}/revoke`, which permanently turns a key off), all three are nested objects:

```json
{
  "created_by": {
    "id": "user_01WxYzAbCdEfGhJkMnPqRsTu",
    "type": "user"
  },
  "principal": {
    "type": "user_actor",
    "user_id": "user_01WxYzAbCdEfGhJkMnPqRsTu"
  },
  "scope": {
    "type": "workspace",
    "workspace_id": "wrkspc_01AbCdEfGhJkLmNpQrStUvWx"
  }
}
```

Each has a `type`, but the ID field differs. `created_by` pairs `type` `"user"` with `id`, `principal` pairs `type` `"user_actor"` with `user_id`, and `scope` pairs `type` `"workspace"` with `workspace_id`.